# Claude Security: what it is and how it analyzes code

Claude Security is a capability built into Claude for finding security vulnerabilities in source code. It does three jobs: it watches codebases continuously, it follows every finding until that finding is fixed, and it proposes targeted patches that a person reviews. The capability is in beta, and it is available to users on Enterprise plans.

## Analysis of the whole codebase

Claude Security scans holistically, which means that it builds an understanding of how the pieces of the code fit together. It traces data as it flows from one file to another and from one repository in a project to another. With that view it can identify complex vulnerabilities and bugs that involve multiple components, which traditional rules-based scanners cannot detect.

## The Deep Scan

Work in Claude Security is organized into projects. A team creates a project and connects repositories to it, with a limit of eight, hosted on GitHub or on other Git providers. Claude then carries out three steps:

1. It reads the code.
2. It writes a threat model, which the project keeps and which Claude uses to decide what to flag and how to rate it.
3. It runs a deep baseline scan.

## Verification before reporting

A suspected issue does not reach the team immediately. Each finding first passes through multi-stage verification, during which Claude critically reviews its own findings. This step happens before anything is surfaced, and its result is fewer false positives and less noise in the list that people triage.